Three tool groups sit on the whiteboard of a funeral home's paperwork agent: routine document chores, notices that the director insists on seeing before they go out, and the company's own calendar server. The developer needs a rule for each.

Permission policies in Claude Managed Agents (beta) map onto these groups. The routine chores fit `auto`, the policy to use for most tools, under which the server allows a call, denies it, or asks you.

The notices need `always_ask`, which holds each call until it is approved. `auto` is wrong for them because it can run a call without approval, so the director might never see it.

The calendar is an MCP server, and `always_allow` lets its calls run without a check. Choose that policy for an MCP server only if you trust the server.